After a short Contracts round, a bar studier wants to see where his score was saved. In the law-student plugin from anthropics/claude-for-legal, the flashcards skill ends every `--session <n>` run (a focused session of N cards) by appending results to `session_history` in `study-plan.yaml`. An entry looks like this:

```yaml
session_history:
  - date: 2026-05-08
    subject: Contracts
    type: flashcards
    n_cards: 5
    right: 3
    partial: 1
    wrong: 1
    stuck_topics: [parol-evidence-rule]
```

The entry records the date, subject, type, number of cards, the counts of right, partial and wrong answers, and the topics he got stuck on. If he has no `study-plan.yaml`, the skill writes the results to a different file instead:

```
~/.claude/plugins/config/claude-for-legal/law-student/session-history.yaml
```